Parcels handled by a local courier go either to a numbered locker or to a street address. The developer modeled the choice with `oneOf`, and the request came back with a 400 error.

For structured outputs on the Claude API (JSON responses governed by your schema), alternatives are written with `anyOf`. Both `oneOf` and `not` are rejected. Placement matters too: `anyOf` can't share a schema object with keywords such as `type` or `properties`, though annotations like `title` and `description` may stay beside it.

```json
{
  "description": "Where the parcel goes",
  "anyOf": [
    { "type": "object", "properties": { "locker": { "type": "integer" } },
      "required": ["locker"], "additionalProperties": false },
    { "type": "object", "properties": { "address": { "type": "string" } },
      "required": ["address"], "additionalProperties": false }
  ]
}
```

Each branch declares its own `type` and `properties`. Claude 5.5 and earlier models follow somewhat different rules and limits.